**Our Claude Desktop bootstrap endpoint sits behind a reverse proxy. Letting it cache responses should be harmless and save load, right?**

It is not harmless. A bootstrap server returns each user's configuration, and that response can carry inference credentials. If a reverse proxy or CDN between Claude Desktop and your endpoint caches it, one user's credentials may be served to the next user who asks.

Set `Cache-Control: no-store` on the response. The reference Node.js handler does this as its first step, before it even looks at the token:

```js
export async function handleBootstrap(req, res) {
  res.set("Cache-Control", "no-store");
  // token validation and profile selection follow
}
```